An office-productivity vendor wants a name suggesting that its agent works alongside staff, and the agent runs on Claude Managed Agents, a beta feature of Claude Platform. The vendor can use "Claude Agent", or put an existing agent name into "{YourAgentName} Powered by Claude". Two candidates have to be dropped from its shortlist, because the branding guidelines prohibit them for partners that refer to Claude: "Claude Cowork" and "Claude Cowork Agent".